**Switching views in the Claude for Government web portal**

*A colleague told me to check my "account view," but I only see a link about a user view. Same thing? And how many views are there?*

Yes, those are two names for one view. The Claude for Government web portal has three views, and the links in the footer move you between them. The admin view is where owners manage their organization. The account view shows your own account, usage, and sessions; the portal's links call it the user view, so you reach it with **Switch to user view** and return with **Switch to admin view**. The third is the tenant view, which tenant administrators (who manage the agency's whole deployment) open with **Switch to tenant view**.